**One class name, two namespaces: `MessageCreateParams`**

The error looked like nonsense: the compiler would not accept a `MessageCreateParams` where a `MessageCreateParams` was expected. A developer on a hiking-trail app had borrowed a colleague's request-building helper and passed its result to a beta Claude call.

The Anthropic C# SDK defines that name twice. One version is in `Anthropic.Models.Messages`, and the other is in `Anthropic.Models.Beta.Messages`. The client path that receives the object determines the correct one: `client.Messages.*` takes the first, and `client.Beta.Messages.*` takes the second. The colleague's helper built the non-beta version, while the trail app called the beta path.

Ordinary C# aliases make the difference visible in a file that needs both:

```csharp
using StandardParams = Anthropic.Models.Messages.MessageCreateParams;
using BetaParams = Anthropic.Models.Beta.Messages.MessageCreateParams;
```

For the beta call, the helper has to build `BetaParams`.